**Q: Claude for Manufacturing, quote-build skill: what are the cost lines?**

A: There are seven. The quote-build skill in Anthropic's Claude for Manufacturing plugin builds a quote's cost from these lines:

1. Material, including a scrap allowance.
2. Labor, as setup and run hours times the labor rate.
3. Machine and burden, as machine time times a rate covering the machine's cost of ownership.
4. Setup, the one-time cost of preparing a machine for the job.
5. Outside processing, meaning heat treat, plating or coating done by a vendor.
6. Tooling, meaning fixtures or dies.
7. Margin, applied on top and shown as its own line.

Each of the seven carries its source and its assumption.